`portal.anthropic.com` is the address of Anthropic's Verification Portal, the site a user profile enrollment link opens. The end customer logs in there with an Anthropic account. Someone with no account for the Claude Console or claude.ai creates one during this step, and someone who belongs to several organizations chooses which to link. Login sessions in the portal are kept separate from those of the Claude Console and claude.ai.